Ingrid's connector returns tide tables and nothing more. Near the end of her Claude Connectors Directory submission she meets statements about payments and generated media, and she assumes she can skip the ones unrelated to her server.

She can't. The Compliance step of the developer portal at claude.ai/directory/manage has seven policy acknowledgments, and all seven are required. They cover:

1. the directory guidelines
2. first-party API usage
3. financial transactions
4. AI media generation
5. prompt injection
6. conversation data collection
7. public documentation

Ingrid reads and acknowledges each one, including those on financial transactions and AI media generation. Compliance is the ninth of ten steps, so only Review and submit remains after it.